An undecided case should not halt a batch of translation work in a Claude Code migration. If the mapping table has no entry and the inventory is silent as well, the agent picks the target's most conservative representation, writes the open question beside a `TODO(port):` marker and continues, because "UNKNOWN is an answer; a stalled batch is not." This procedure is the UNKNOWN rule of `templates/RULEBOOK.md` in the Claude Code Migration Kit.